**Why add another step after triage?**

*New to agents here. The Claude Cookbook vulnerability detection agent already has a readable triage table, so why does it call the model one more time?*

The triage table is written for people, while issue trackers, dashboards and SIEMs need structured data. The last stage of that Python Claude Agent SDK tutorial (April 22, 2026) is therefore a report step: one final `query()` call that converts the triaged findings into JSON conforming to an explicit schema.

This call is toolless. It is configured with `allowed_tools=[]` because the triaged text is already in its prompt. The result is an object with a `findings` array, which you can validate with `jsonschema`, map to SARIF or your ticket schema, and POST to your tracker.